**Compatibility sheet: models, platforms and model-specific cautions for Claude adaptive thinking**

Adaptive thinking is the feature by which Claude decides, request by request, whether to reason and how long. This sheet lists where it runs and two behaviors to plan around.

*Models*

| Family | Supported IDs |
| --- | --- |
| Fable | claude-fable-5, claude-fable-5-1, claude-fable-5-2 |
| Mythos | claude-mythos-preview, claude-mythos-5, claude-mythos-5-1, claude-mythos-5-2 |
| Opus | claude-opus-4-6, claude-opus-4-7, claude-opus-4-8, claude-opus-5, claude-opus-5-5, claude-opus-5-6 |
| Sonnet | claude-sonnet-4-6, claude-sonnet-5, claude-sonnet-5-5, claude-sonnet-5-6 |
| Haiku | claude-haiku-5-5 |

*Platforms.* The feature is stable on Microsoft Foundry, on Claude Models on Google Cloud in both its Google managed and Anthropic managed versions, on Claude Platform on AWS, on Amazon Bedrock and Amazon Bedrock (bedrock-runtime), and on the Claude API.

*Data retention.* It is eligible for zero data retention (ZDR). Restrictions apply to Covered Models.

*Caution for Claude Opus 5.6.* A prompt that wants a bare number, sent at `low` or `medium` effort (the two lowest settings for thinking depth), occasionally gets a miscalculated result because steps were skipped. Have the model work out the calculation.

*Caution for Claude Sonnet 5.6.* The general system prompt text for less thinking on every turn reads: "Thinking adds latency and should only be used when it will meaningfully improve answer quality, typically for problems that require multistep reasoning. When in doubt, respond directly." Asking Claude Sonnet 5.6 for a direct answer can lead to errors in multistep calculations. For that model, reduce thinking by beginning the conversation with the system prompt text from its own prompting guide.